**Square Instant Transfer and payout timing**

Square Instant Transfer changes when Square funds can reach a user's bank. According to the settlements reference in the month-end-prep skill of Anthropic's Small Business plugin, a user who has it may receive funds on the transaction date itself. The reference files this under same-day payouts and gives the next business day as Square's default arrival time.